**Can I list all compliance review items in Rust with Anthropic's SDK?**

No. The Anthropic Rust SDK (anthropic-sdk-rust) has no list method for compliance review items. The beta group `client.beta().compliance().review().items()` offers a single call, `retrieve(ItemRetrieveParams)`, which fetches one item. It sends `GET /v1/compliance/review/items/{item_id}`, so the request targets a specific item ID, and awaiting it returns a `BetaComplianceReviewItem`.

```rust
// params is an ItemRetrieveParams
client.beta().compliance().review().items().retrieve(params).await
```

Within `client.beta().compliance().review()`, the groups that do have a `list` method are `cases()` and `notices()`. Items are the exception and are retrieved one at a time.